**Q: SSH host rebooted mid-turn, Claude Desktop was open the whole time. Will Claude resume? Forever?**

It can resume, but not forever. From Claude Desktop 2.42304.0 onward, if the app stays open while the Claude Code engine of an SSH remote session ends mid-turn (a host restart is a typical case), Claude Desktop can start a new engine and tell Claude to continue. The app gives up after three continues or 24 hours. In this case it does not first check whether the old engine left any commands running on the host, so a command that was interrupted may still be running or half done when Claude continues, and Claude can start it again.